# Questions and answers: MCP tunnel versions, charts and upgrades

These answers concern MCP tunnels in Claude Enterprise. A research preview tunnel is recognizable in claude.ai by a **Beta** badge, a **Beta token**, or the absence of a **Connect tokens** section on its page.

**The tunnel client logs `is below minimum supported version`. Which upgrade applies?**
Most installs upgrade to the latest release. The exception is a research preview tunnel running a release earlier than 3.0.0, which goes through the upgrade-from-research-preview procedure.

**Can an old tunnel produce `invalid credential` as well?**
Yes. A research preview tunnel for chart 2 or earlier, marked "This is a beta tunnel", is one of five causes, and upgrading from research preview resolves it. The remaining four have their own fixes. A connect token from another tunnel gets replaced, and a tunnel ID that differs from the tunnel's page gets corrected. An archived tunnel can't come back, so you create a new one. A plan or compliance configuration that rules out tunnels goes to the Anthropic account team.

**Helm stopped with `chart reference digest mismatch`. Should the digest from the error go into the command?**
No. It may be the digest of a replaced chart. Set your command's chart version and digest beside your records or the MCP tunnel releases list. If neither is wrong, contact your Anthropic account team.

**An urgent change has to ship while the mismatch is unresolved. What works?**
Take `:<chart-version>` out of the chart address, and keep the digest that you verified.